Marc drives a delivery van and fills his family's grocery cart by talking to Claude during his lunch break. With the cart ready, he asks himself where the purchase actually gets completed: in the chat, or somewhere else?

For the Carrefour plugin in the Claude marketplace, the listing places that last step on the retailer's own website. The French text reads "Zéro stress : finalisez en un clic votre commande sur le site Carrefour.fr", or in English, "Zero stress: finalize your order in one click on the Carrefour.fr site." The instruction is addressed to the shopper, so Marc is the one who finalizes the order. As the listing describes it, he asks Claude and his idea becomes a cart, and then he completes the order on Carrefour.fr. The single click is the listing's own claim.